**Our naming script renamed every Claude Platform workspace to a `team-env` pattern, but Update Workspace refused one of them. Could I archive that one and recreate it under the right name?**

If the refused one is the default workspace, neither approach will work. Every organization has a default workspace, and it can't be renamed, archived, or deleted. Update Workspace accepts its `wrkspc_` ID but rejects a new name, which explains the failure your script hit. Have the script skip it. If you want a workspace matching your pattern, create an additional one. Keeping the default around costs you nothing against the workspace maximum (1,000 per organization by default), because the default workspace isn't counted.